When searching RubyGems for Anthropic's library for calling the Claude API from Ruby, the package to look for has a one-word, lowercase name: `anthropic`. That gem is the Anthropic SDK for Ruby, which runs on Ruby 3.2.0 or later. An application declares it as a dependency by that exact name in its Gemfile.

```ruby
gem "anthropic", "~> 2.25.0"
```